# Troubleshooting: the file policy doesn't confine uploads from a containerized browser

**Applies to:** the browser toolset (beta) in the Claude Python and TypeScript SDKs.

**Symptom.** You configured `BetaLocalFilePolicy` (Python) or `BetaNodeFilePolicy` (TypeScript), the path checks that ship with the SDK, and enabled `file_upload`. The browser runs in its own container, and the policy's checks say nothing about the files that the browser reads there.

**Cause.** Two filesystems are involved. The recommended layout puts the code that calls the Claude API outside the browser's container, because that code has the API key and the conversation. Both the tool runner and `tool_result` (TypeScript: `toolResult`) execute the toolset inside that code's process. The shipped policy inspects paths on that process's filesystem, while the browser reads and writes its own. A browser in this position is called remote. The term also covers one reached at a DevTools URL and one from a hosted browser service.

**Why nothing warned you.** The SDK has no way to detect that a browser is remote.

**Fix.**

1. Turn `file_upload` off.
2. Re-enable it only if your driver, the code that operates the browser, supplies its own `BetaFilePolicy` and checks upload paths where the browser runs. Such a policy vets each upload's paths and document IDs, and it determines whether a download's path is shown to Claude.
3. Make the browser refuse downloads unless its own host has the confined download setup.

**What still works.** The URL policy, request interception, and the `confirm` approval callable run in your process for a remote browser too.